**Google Cloud wants an `@` and a date in our Claude Haiku 4.5 model name. What goes after the `@` for Claude Haiku 5.5?**

Nothing: there is no `@` part anymore. The string `claude-haiku-4-5@20251001` belongs to the Google managed version of Claude Models on Google Cloud, and its Claude Haiku 5.5 replacement is plain `claude-haiku-5-5`. The Anthropic managed version on Google Cloud used a hyphenated date, `claude-haiku-4-5-20251001`, and it moves to `claude-haiku-5-5` too.

The same ID works on two more platforms. Claude Platform on AWS and Microsoft Foundry both called the older model `claude-haiku-4-5`, and both call the new one `claude-haiku-5-5`. Keep Claude Platform on AWS separate from Amazon Bedrock in your configuration, because Bedrock has its own IDs that include `anthropic.`.